**Review comments on a browser agent's design note**

A developer submitted a design note for an agent that uses Claude's browser use tool, the toolset that lets Claude navigate and act on webpages. The agent sends Messages API requests with this entry in `tools`:

```json
{ "type": "browser_toolset_20260801" }
```

The reviewer corrected four statements.

**"Anthropic's servers load the pages and perform the clicks."** This is backwards. Browser use is client-side, so our application executes each call in the browser we run. Anthropic performs none of those actions and keeps no page content beyond standard API handling.

**"The tool qualifies for zero data retention without conditions."** Please add the qualifier. It is eligible for zero data retention (ZDR), but restrictions apply to Covered Models. A note that drops this condition overstates the eligibility.

**"Our test request succeeded, so the tool must be covered under HIPAA readiness."** The inference doesn't hold. Browser use is not HIPAA eligible and is not covered under HIPAA readiness. Requests containing the tool go through anyway, because they are not blocked. Success of a call cannot be read as coverage, and ZDR eligibility doesn't change the HIPAA status either.

**"These statuses describe the API in general."** Narrow this to the actual scope. The pairing of ZDR eligible and HIPAA not eligible is stated for `/v1/messages` with the `browser` toolset, which is how this agent calls the API.

The reviewer proposed replacement text: "Browser actions run in our environment. For `/v1/messages` with the `browser` toolset, the tool is ZDR eligible, with restrictions for Covered Models. It is not HIPAA eligible, although such requests are not blocked."